**Automatic, manual and information-only controls compared: losing an attestation**

Security posture, the claude.ai Organization settings page headed Security Center, compares an organization's Claude settings with Anthropic's recommended controls. An attestation is a person's recorded statement about a control: Completed, Accepted risk, or Failed. How an attestation ends, and what remains afterward, depends on the kind of control.

| | Automatic (`sso_enabled`) | Manual (`oauth_conditional_access`) | Information-only (`allowed_invite_domains`) |
| --- | --- | --- | --- |
| Ends when someone changes or clears it | Yes | Yes | Yes |
| Ends when `review_date` arrives | Yes | Yes | Yes |
| Ends when the current value changes | Yes | No | Yes |
| Accepted risk ends when the check passes | On some controls | No | No |
| Result with no attestation in effect | Whatever the check gives | `not_attested` | `descriptive` |

The first two rows are common to every kind. `review_date` is the attestation's end date; it falls 90 days after the save unless the person saved without one.

The third and fourth rows apply where Security posture has a value or a check to watch. A manual control has a person deciding its result because Anthropic cannot read the setting, so only a person or the calendar ends its attestation.

The last row shows what is left. An automatic control returns to its comparison of current and recommended values, and a manual control becomes Not attested. An information-only control is unrated whether attested or not.

These endings leave different traces in the Compliance API Activity Feed. Attesting, changing, and clearing each produce an activity that tells you who acted and when. An ending that happens automatically is recorded only sometimes, so the feed can be silent about an attestation that has lapsed.